**Could Anthropic overwrite or remove a response we filed on a Safety Case?**

No. In an Amazon S3 bucket used as customer-owned storage for Enterprise Frontier Safeguards (EFS, in beta), `review-responses/` is your team's prefix, and no Anthropic role can write, change, or delete files in it.

The people who write responses need the read permissions for Transcripts and Safety Cases, plus two more in their own IAM policies:

* `s3:PutObject` on `review-responses/*`
* `kms:GenerateDataKey` on the bucket's key

Upload each response with the bucket's default encryption. Anthropic can't read a response that is encrypted under some other KMS key. Also note that the setup file's lifecycle rules expire responses after the number of days set for them.